No platform offers Claude Managed Agents beyond beta status. The four that offer the beta are Claude Models on Google Cloud (Anthropic managed), Claude Platform on AWS, the Claude API and Amazon Bedrock, and on that last one certain agent-definition behavior differs. The beta is tied to a dated header, which is `managed-agents-2026-04-01`.